The Crossbeam plugin for Claude includes eight tools whose names begin with `get`, half of the 16 tools in its Claude marketplace listing:

- `get_account_context`
- `get_ecosystem_activity`
- `get_list_context`
- `get_partner_context`
- `get_partner_opportunity_context`
- `get_partner_overlaps_shared_context`
- `get_partner_suggestions`
- `get_partner_wishlist`

Five of these eight names end in `context`.